Large-scale conferences, trade shows, and field events are the event types named in one Claude marketplace listing as running on an enterprise platform for event marketing and management. That platform is RainFocus, and the characterization comes from RainFocus's listing on claude.com. The page presents a connector for managing attendees, sessions, exhibitors, and meetings of RainFocus-powered events from Claude.